How long does the screen stay empty before a streamed Claude response shows text or a tool call? That interval ends only after any thinking is over and the first text or tool call arrives. It is the metric to choose when somebody is watching the stream. The `/claude-api latency-optimize` workflow lists it as time to first output (TTFT), another name for time to first visible output.